An agency sells a PHP help-desk product that each customer hosts in its own cloud account. One customer runs on Amazon, a second on Google and a third on Microsoft, and all three want Claude-drafted ticket replies through their existing cloud provider. The lead developer is bracing to write three separate integrations from scratch.

The official Anthropic SDK for PHP already includes a client for each of these platforms:

- Amazon Bedrock uses `Anthropic\Bedrock\MantleClient`, created with `new MantleClient(awsRegion: 'us-east-1')`.
- Google Vertex AI uses `Anthropic\Vertex\Client`, created with `Vertex\Client::fromEnvironment()`.
- Microsoft Foundry uses `Anthropic\Foundry\Client`, created with `Foundry\Client::fromEnvironment()`.

The product can select the class from each customer's configuration. Two extra Composer packages come into play: `aws/aws-sdk-php` is needed for reading AWS credentials from the environment, and `google/auth` is needed by the Vertex AI client.